Something to print and work from while dialing: that is the purpose of the CALL SHEET in Anthropic's Small Business plugin. Each lead gets a row with the goal of the call, two or three brief talking points and an empty outcome line to scribble on. Charts and stat tiles are left out, because it isn't a dashboard. Styled by `../../shared/artifact-style.md`, it accompanies the chat summary (ranked list with talk tracks, calendar proposals to confirm, then follow-up drafts) and never stands in for it. The `call-list` skill renders it.